A purchasing lead has just approved the package asking new vendors to price a stamped clip. He wonders whether the help stops there, leaving him to send, chase and compare alone, and who ends up picking the winner.

In the Claude for Manufacturing plugin, the `supplier-escape-to-alternate-source` chain ends at release of the RFQ (request for quotation) package, but the sourcing event does not. The `supplier-quote-request` skill carries it on. It provides one email draft per supplier for the buyer to send, response tracking and chases, the returned bids read into one shape and compared, and a recommendation. The buyer decides, and the skill records who decided and when. None of this follow-on work is a third gate of the chain, which has two: a named human owner for the supplier-caused determination, and a person's release before anything goes outbound.